Showing users what Claude Sonnet 5.6 is doing takes a rendering step and a request step in Messages API code. For rendering, output `text` blocks along with every `thinking` block that has content, keeping the order in which they came. Asking in the prompt for progress updates between tool calls is an additional option. For the request, choose `"summarized"` or `"updates"` (the latter requires the `thinking-display-updates-2026-08-18` beta header) and assign it to the thinking configuration's `display` field, named `display_` in Ruby and `Display` in C# and Go.